An organization whose inference gateway runs on a different host from its Claude Desktop bootstrap server (the endpoint that serves per-user JSON configuration) needs a response that can point to that other host. One mode permits this: the app treats the two as independent hosts under your control, drops the same-origin requirement known as origin pinning, and accepts any HTTPS host in the response. The tradeoff is that nothing except the bootstrap server's own integrity decides the destination of inference traffic. This mode applies when you supply `bootstrapOidc`.